An orthopedic surgeon's office has set up a tool that lets Claude look up physician service codes. The practice administrator asks how an operative report's description of a repair becomes a checked code.

The procedure-coding skill in Anthropic's anthropics/healthcare repository covers this for CPT codes, both the five-digit kind and Category II tracking codes (four digits plus F, written ####F). If a CPT lookup connector is available, the skill tells Claude to call `cpt_search_codes` with the service described in plain words taken from the note. Claude then confirms the result with `cpt_lookup_code`.

For the repair, the search wording comes from the surgeon's own report, and the code is confirmed before it goes on the claim list. According to the skill's README, this `cpt_codes` connector is optional, and no CPT data ships with the skill or its connector by default because CPT descriptors are AMA-licensed.